**`password_manager_integration_enabled`**

In the Claude API's compliance activity feed, `password_manager_integration_enabled` is the `type` of a `PasswordManagerIntegrationEnabled` update. It means the password manager integration setting was changed for the organization. The entry sits in the `updates` array of a `ClaudeOrganizationSettingsUpdated` activity returned by `GET /v1/compliance/activities`, and its `current_value` and `previous_value` fields are each an optional boolean or null.

```json
{
  "type": "password_manager_integration_enabled",
  "current_value": true,
  "previous_value": false
}
```